One constant holds the model name in a hotel chain's booking assistant. It was set while the team called Claude Sonnet 5.6 through the Claude API. A regional office now wants the assistant to run on Amazon Bedrock, and the developer wonders whether the string can stay the same.

It cannot. A model ID is the string that names the model in a request, and Amazon Bedrock (bedrock-runtime) is the one platform where the ID for Claude Sonnet 5.6 differs:

```text
global.anthropic.claude-sonnet-5-6
```

The other five platforms share the shorter form:

```text
claude-sonnet-5-6
```

Those five are the Claude API, Microsoft Foundry, Claude Platform on AWS, Claude Models on Google Cloud (Google managed), and Claude Models on Google Cloud (Anthropic managed). Claude Platform on AWS is separate from Amazon Bedrock and takes the short ID, so the developer should choose the string by platform.